`mcp_server_name` links an `mcp_toolset` entry to its MCP server in Claude Managed Agents (beta). Its value must match the `name` of a server in the `mcp_servers` array, as in this Python snippet:

```python
mcp_servers = [
    {"type": "url", "name": "github", "url": "https://mcp.example.com/github"},
]
tools = [{"type": "mcp_toolset", "mcp_server_name": "github"}]
```

Java and PHP use `mcpServerName` and `mcpServers`. C# uses `McpServerName` and `McpServers`. Go uses `MCPServerName` and `MCPServers`. In both C# and Go, `name` is written `Name`.